`/capture-tasks-from-meeting-notes` is a skill in the Atlassian MCP plugin, which connects Claude Code to Atlassian Cloud products. It does two things with a set of meeting notes: it extracts the action items, and it creates assigned Jira tickets. The plugin's listing shows a related example prompt, "Create Jira tasks from these meeting notes".

```
/capture-tasks-from-meeting-notes
```